A grant-writing assistant reads pages from funders all over the web and saves its drafts to Notion. The nonprofit's developer wants the Notion key sent to Notion and to no other site.

Claude Managed Agents (beta) handles this through the `networking` setting of an `environment_variable` vault credential, whose placeholder is replaced by the real secret at egress. In the Python `auth` object:

```python
auth = {
    "type": "environment_variable",
    "secret_name": "NOTION_API_KEY",
    "secret_value": "ntn_your-secret-here",
    "networking": {
        "type": "limited",
        "allowed_hosts": ["api.notion.com"],
    },
}
```

With `"type": "limited"`, the secret can be substituted only for hosts in `allowed_hosts`. The alternative, `"type": "unrestricted"`, exists for callers that reach domains nobody can enumerate in advance. Limiting is strongly recommended for security, since the key is then never shared with unauthorized hosts. The environment must allow the domain too, and self-hosted sandboxes don't support this credential type yet.